**Q: Retention period for the old Claude for Government web app data? Need to know how long it's held.**

Ask your agency's Anthropic representative. That is the contact for finding out how long your agency's data from Claude for Government Web is kept. Claude for Government Web is the browser app that has been retired in favor of Claude Desktop connected to Claude for Government. Anthropic does still keep the web app's conversations, projects, and files so that users can import them, but the length of time is a question for the representative. The same person is the contact for legal holds and records requests that cover the web app.